On Claude Platform on AWS, Access Transparency is activated workspace by workspace. It records Anthropic personnel access to the data it covers, and it comes on when you turn on Enterprise Frontier Safeguards (EFS, beta) for a workspace or attach a customer-managed key to that workspace. You can't turn it off afterward. If you offer EFS to customers, the organization that carries their traffic follows different rules.